**Worked example: two imperfect overnight runs of `morning-plant-pulse`**

This example applies the rules of `morning-plant-pulse`, the overnight reporting skill of the Claude for Manufacturing plugin, a reference implementation that is not actively maintained.

*First run.* Suppose an unattended run starts at a plant with no downtime cost-per-hour, in a session that lacks the `Artifact` and `ArtifactData` tools used to publish the dashboard and store its records.

Before building the page, Claude is told to load `reference/compute-engine.md`, which describes what `pulse_model.json` holds and how each part is labelled. If a match between records rests on a normalization that nobody has approved, `shared/approval-gates.md` is read as well. At the pricing stage only scrap gets a price, and the report says downtime is unpriced.

Since the tools are absent, the page is given in the conversation with its placement line ("save it over yesterday's") and the words "the dashboard was not updated." The day record, the chain's record for that production day, still appears in the structured output, marked not stored. The reply may not say "updated," "scheduled" or "shared." Any claim about what triggered the run has to wait until `shared/scheduling.md` has been read.

*Second run.* Suppose the tools are present the next night, but the Open work page cannot be written. That page is where the `## Dashboards` line, the link to the dashboard, would be saved. Here the instruction is to find the dashboard by its exact title, report the URL, and say that the link was not saved.

The first case loses the dashboard update and the stored record. The second loses only the saved link.